`modernize-status` is a command in the Code Modernization plugin, which lives in Anthropic's claude-plugins-official repository on GitHub. It takes one argument, `<system>`, the name of the legacy system being modernized, and reports on a single screen where that system's modernization stands. The report covers progress so far, which artifacts are stale, and the exact next command to run. Its own description tells users to start with it when they are unsure: "Where am I? Progress, what is stale, and the exact next command to run — start here when unsure".